**Authenticating a TypeScript MCP client with an ID and secret**

A TypeScript service that holds a client ID and secret can reach an MCP (Model Context Protocol) server without a browser login. It should name the authorization server that issued those credentials in `expectedIssuer`, so the client sends them nowhere else. A leaked secret lets an attacker silently authenticate as the application until the secret is rotated, so keep it out of version control. The class for this setup comes from `@modelcontextprotocol/client` and is called `ClientCredentialsProvider`:

```typescript
const provider = new ClientCredentialsProvider({
  clientId: "my-service",
  clientSecret: "s3cr3t", // sample value
  expectedIssuer: "https://auth.example.com",
});
```